**The `context-management-2025-06-27` beta flag**

`context-management-2025-06-27` is the beta flag that the Claude Cookbook tutorial on memory and context management (written for Claude Sonnet 4.6, dated May 22, 2025) marked as required. The tutorial described both features as in beta and combined the memory tool, extended thinking and context editing (automatic clearing of old context) in one Python SDK call, shortened here:

```python
response = client.beta.messages.create(
    betas=["context-management-2025-06-27"],
    model="claude-sonnet-4-6",
    messages=messages,
    tools=[{"type": "memory_20250818", "name": "memory"}],
    thinking={"type": "enabled", "budget_tokens": 10000},
    context_management={"edits": [...]},
    # remaining arguments omitted
)
```